Wei deploys a small MCP server with no database and restarts it for each release. It sends callbacks for two things: mail from Gmail, and incidents that PagerDuty pushes in. He wants to know what a restart costs.

The non-normative SDK guidance in SEP-3415, the MCP Events Extension (created 2026-10-05, status Final), describes this trade for webhook mode. Short granted TTLs (subscription lifetimes) make in-memory state sufficient, with no external storage. A restart loses every webhook subscription, and clients resubscribe on their next refresh cycle, passing their last persisted cursor, the marker of where they stopped.

The outcome depends on the event type. One backed by a durable upstream, as with Gmail's `historyId`, resumes without gaps. An emit-only event type, whose upstream pushes events and offers no change feed to query by cursor, loses whatever occurred during the outage. Wei's PagerDuty incidents fall in that second group.